Tidiness backfired on a rail-journey helper. Each user turn ends with a line such as "Train delayed 8 min", and the developer wrote a cleanup function that strips the outdated lines from earlier turns before sending the conversation to the Claude API again. Cache reads dropped once it shipped.

The cleanup function should go. Prompt caching on Claude Platform depends on a byte-exact match between the start of the new request and what was cached before. Deleting or editing an old status line changes an earlier message, which invalidates everything after it, and that part is written again instead of read.

Each earlier turn should be resent exactly as it was first sent, with its stale delay line still inside. The current delay goes only at the end of the newest user turn, after the last cache breakpoint, the marker that ends the cached portion.